Returning from two days off, a real estate agent wants to know who has written and is still waiting, and she also has a new buyer to add and an existing client whose details have changed. Her WhatsApp Business work runs through LetsBot, and the LetsBot connector for Claude offers six tools for reading and editing contacts and chats. `get_unread_contacts` addresses her first question about who is waiting, and `get_my_chats` retrieves her chats. For looking people up there are `get_contacts`, in the plural, and `get_contact` for a single one. The new buyer is added with `create_contact`, and the changed details are handled by `update_contact`. All six work on the agent's own LetsBot data.